**Annotated request log: a code-indexing agent leaves its thread and returns**

This illustrative log follows an agent on the Claude Messages API that uses a message thread (beta, header `message-threads-2026-08-12`), async tools, and the `compact_20260112` edit for compaction at a token threshold, sent in the one form a thread allows. A late result is an async call's result delivered on a later request.

**Request 1, create.** Full `messages`, `system` and `tools`. Claude starts an async call to index repository A.

**Request 6, continue.** Indexing is done. The late result sits at the front of the first message, with the user's question after it. The API returns 404 `thread_not_found`, although request 5 succeeded shortly before. The client expects this possibility whenever it sends a late result.

**Request 7, create.** The client replays the whole conversation from its own copy, late result included.

**Request 15, continue.** The response contains a `compaction` block while a call indexing repository B is still running.

**Request 16, no `thread`.** The full conversation goes out with the `compact_20260112` edit still set. The messages before the block remain, followed by the block.

**Requests 17 to 29, no `thread`.** Repository B's result is delivered along the way. The client stays off threads, since no later `compaction` block has appeared.

**Request 30, no `thread`.** A new `compaction` block arrives. It has a summary, and no call is running at it, so both conditions for returning hold.

**Request 31, create.** The next thread starts from that block alone.

Had the block at request 30 lacked a summary, or had another call been running at it, request 31 would have gone out without `thread` as well.